The honest-limits language of binder-gauntlet, Anthropic's skill for designing and checking de novo miniprotein binders, names five properties that computation cannot sign off on. Its dossier sentence reads: "Solubility, expression, aggregation, stability and protease resistance are measured properties; the descriptors here flag risks and cannot clear them." The descriptors are the computed values in the dossier. The sentence belongs to the developability caveats in `references/honest-limits.md`.